Keeping an old SDK build out of committed lockfiles is the reason that the Anthropic TypeScript SDK's ecosystem test runner installs in two steps. First comes a frozen install from the project's committed lockfile, which covers dependencies pinned to exact versions. Second, the tarball at `../.pack/anthropic-ai-sdk.tgz` is added over that result. The rule this places on project authors is to leave one package out of `package.json` entirely: the SDK itself, `@anthropic-ai/sdk`.